Application Administrator and Cloud Application Administrator are roles that let you create service principals in your Microsoft Entra tenant, which the Azure Key Vault setup for Claude's customer-managed encryption keys (CMEK) requires. An equivalent custom role also works. Separately from the tenant permission, you must be able to create keys in the key vault and to assign RBAC roles on that vault.